Extensive prompt engineering (crafting instructions that get good results from a model) was needed to use the AI tools that could in theory help content creators, and most creators lacked the time to learn it. Coaches, nutritionists and beauty bloggers were the people in question when one CEO noted, "Few people understand how to do this well." That CEO is Ilia Pankratov of ChatPlace, whose team saw this access barrier as the second of two ways AI was failing creators.